**Q: How can I see from the terminal which Claude models Amazon Bedrock offers in my AWS region?**

Use the AWS CLI's `list-foundation-models` command, filtered to Anthropic as the provider:

```bash
aws bedrock list-foundation-models --region=<region> --by-provider anthropic --query "modelSummaries[*].modelId"
```

Replace `<region>` with the region that you want to check. For `us-west-2`, the command becomes:

```bash
aws bedrock list-foundation-models --region=us-west-2 --by-provider anthropic --query "modelSummaries[*].modelId"
```

The result is a list of the Claude models available in that region, identified by `modelId`. Since the command checks one region at a time, run it again with another value to compare regions. The AWS CLI has to be installed and configured first. This command was recorded in the evaluation log of the Claude Cookbook's "Retrieval augmented generation" guide, published July 2, 2024.